**Troubleshooting Claude connectors**

Connectors are Claude's links to outside services. Find the symptom that matches yours.

**Authentication fails.** Disconnect the connector and connect it again, using a private window with your other Claude tabs closed. If that doesn't work, remove Claude's access in the service's own settings and connect once more. The service's admin may also need to turn on access. When you contact Support, include the newest `ofid_` reference from the error, the connector name, and the time with its timezone.

**The connector is connected, but one of its tools fails.** This kind of failure has no reference ID. Send Support the connector, the tool name and the time of the failure.

**You see "This corporate identity belongs to an Enterprise that manages access through their own Claude account."** The account you're connecting uses an email address on a domain that an Enterprise organization has verified, and that organization restricts connections to its own Claude accounts. Sign in to your organization's Claude account and connect the service from there. If you have no Claude account in that organization, ask your admin for access.

**A custom connector won't connect or times out.** A custom connector is a remote MCP server that you added yourself. Claude reaches it from Anthropic's cloud infrastructure, not from your machine, and this holds even in Cowork or Claude Desktop, which run locally. A server behind a corporate firewall, on a private network or otherwise unreachable over the public internet will fail unless it uses an MCP tunnel. Allowlist Anthropic's IP ranges in your firewall or, on an Enterprise plan, use an MCP tunnel instead.